**I've just written `.claude-plugin/marketplace.json` for my Claude Code plugin. Is there anything that I should run before I push it?**

Yes. Open a shell in the repository and validate the directory:

```bash
claude plugin validate .
```

The dot means the current directory, so run the command from the repository that holds the file. Do it before the push, since a marketplace that you run yourself has no submission form: the plugin is published once `marketplace.json`, the catalog that lists your plugin and where to fetch it, is in the repository. From then on, anyone who can clone the repository can install from it.